**A refused OAuth request through the self-hosted Agent Proxy**

Listing only the API's host for an OAuth secret causes Claude Code's self-hosted Agent Proxy to refuse the request, and so does listing only the token endpoint's host. The proxy needs both: the host of the token URL, plus each host where the credential gets used. The requirement holds whether the secrets file entry contains an OAuth 2.0 client credentials client secret (the stored value for that type) or a private key, JWT bearer keys included. Add the missing host to the entry's `allowed_hosts` field.